# Troubleshooting: the `anthropic-skills` row dropped in plugin analytics

**Symptom.** A dashboard built on the Claude API endpoint `GET /v1/organizations/analytics/plugins` shows the row with `plugin_name` set to `anthropic-skills` declining, and it looks as if members stopped using skills.

**What the row measures.** In most cases `anthropic-skills` is not a plugin that anyone installed. It gathers the use of skills that the Claude desktop app adds to some of the Cowork and Claude Code sessions it runs. Anthropic's built-in skills and skills enabled on a member's account are examples.

**Possible cause.** Skills used in chat or in cloud sessions almost never count toward this row, so the number can shrink while skill use holds steady. One case is work moving to chat or cloud sessions after the organization turns on Chat and Cowork unified (Cowork's features inside claude.ai chat).

**Where the usage is not.** Looking in the `third-party` row will not recover it. That row holds activity from plugins whose name the client did not provide, and skill use recorded with no plugin appears in no `/plugins` row whatsoever. Outside desktop sessions, that can cover skills enabled on a member's account.

**Check the timing too.** If the dip is small and limited to the most recent days, remember that plugin data typically arrives with a 1-day lag, which varies by query, and may be revised by a few percent over the following days.

**Resolution.** Measure skill use with the `/skills` analytics endpoint, and keep `/plugins` for plugin installs and invocations.